**`harness_paths`: guarded files**

`harness_paths` is a field in `_state.json`, the state file of the `/claude-api hillclimb` loop for tuning a Claude-powered app against a fixed eval. A round's patch that touches any listed path causes the next run to stop for `--approve-harness`. The right response is to show the user the diff and wait for their OK. Such a round is not to be run unattended.